**"invalid new-expression of abstract class type"**

When a Linux build against the Zoom Meeting SDK fails with "invalid new-expression of abstract class type", a listener class has probably skipped a required method. According to the Zoom plugin's Meeting SDK reference, the SDK's event listener interfaces carry many pure virtual methods, and every one must be implemented, even if the body does nothing. Checking the SDK header reveals the full interface. A do-nothing override from an `IMeetingServiceEvent` listener is shown here:

```cpp
void onSuspendParticipantsActivities() override {}
```